A how-to app converts user questions into numbered steps in JSON. Its code treats any HTTP 200 as a success. One user submits a harmful request, and the parser fails on a reply that doesn't fit the expected shape.

Structured outputs on the Claude API don't switch off Claude's safety and helpfulness properties. When a request is refused for safety reasons, the response has a 200 status code and `stop_reason: "refusal"`. The refusal message takes precedence over schema constraints, so the output might not match the schema. The tokens generated are billed.

The status code alone can't separate this case from a good answer, so the app needs to read the stop reason. In Python, with `response` from `client.messages.create`:

```python
if response.stop_reason == "refusal":
    print("The request was declined")
```

Only an `end_turn` reply should go to the JSON parser.